Field technicians for an elevator-repair company dictate notes, and the backend wants every note to end up as a call to its `file_work_order` function. The developer guarantees this by requiring the model to call that function each time. On Claude Sonnet 5.6, the requests come back as 400 errors.

This technique is forced tool use: a tool choice of `tool` or `any`, which obliges the model to call a tool. Claude Sonnet 5.6 doesn't support it, and a Messages API request carrying either value can return a 400 error. Changing from `tool` to `any` therefore solves nothing.

Claude Sonnet 5.6 takes two tool choice values, `auto` and `none`. The developer replaces the forced value with `auto` so that the function stays available, and adopts an alternative to forced tool use for the cases where a work order is essential.